Code review at a theatre's box-office software team turns up three different ways of connecting to Claude in three Java services. The lead wants a rule for which is right when.

The Anthropic Java SDK has three client setups, each with its own occasion:

```java
// Default: credentials resolved from the environment
AnthropicClient local = AnthropicOkHttpClient.fromEnv();

// A specific key must be injected
AnthropicClient injected = AnthropicOkHttpClient.builder()
    .apiKey("your-api-key")
    .build();

// The key is not scoped to one workspace
AnthropicClient withWorkspace = AnthropicOkHttpClient.builder()
    .fromEnv()
    .putHeader("anthropic-workspace-id", "wrkspc_...")
    .build();
```

`fromEnv()` is the default and the preferred choice for local development, because no key gets hardcoded. It resolves `ANTHROPIC_API_KEY`, `ANTHROPIC_AUTH_TOKEN` or an `ant auth login` profile. The `.apiKey(...)` form is reserved for code that has to supply one particular key. The third form still reads the environment and adds the workspace id as a header.